Picking the wrong region for an Enterprise Frontier Safeguards (EFS) S3 bucket on Claude Platform surfaces at one of two moments. During the Terraform apply, the run halts if your AWS profile or `AWS_REGION` doesn't match the `region` variable, or if it points to GovCloud (US), China or any other part of AWS outside the standard `aws` partition. After the apply, a bucket whose region differs from the one entered in the Claude Console fails "Test setup". Follow the region in the Console's command. If you don't have that command, Anthropic recommends us-east-1.